**Incident review: a support bot fails on its second turn with Claude Fable 5.2**

This is an illustrative case. A team moved its support bot to `claude-fable-5-2` on the Claude API. First messages worked, but follow-up messages came back as 400 errors reading `The block is bound to a different conversation`.

**Cause.** The bot's own code assembled each request, and it rewrote the `system` prompt every turn to include the ticket's current status. Claude Fable 5.2 and Claude Mythos 5.2 reject a request that fails the prefix check, which tests whether the `system` prompt, the `tools`, or any earlier message has changed since the model produced a thinking block. The thinking block from turn one arrived behind a different `system` prompt, so the check failed.

**Why another service was spared.** The team's second agent ran on the Claude Agent SDK. When that SDK, Claude Code, claude.ai, or Claude Managed Agents builds the requests, the prefix check requires no change from the developer.

**Mitigation.** The team sent the `thinking-binding-controls-2026-08-01` beta header and set `thinking.block_binding.prefix_mismatch_behavior` to `"drop_block"`. Requests went through without the affected blocks, and each response listed what was dropped in its top-level `input_transformations` array. The setting was treated as temporary, since dropped blocks can drive output tokens up.

**Lasting fix.** The request builder now follows these rules:

- `system` and `tools` stay identical from the first turn to the last.
- `messages` only grows, and no earlier message is edited, reordered, or removed.
- Each assistant turn goes back exactly as the API returned it, with all blocks in their original order.

**Missed step.** Code that alters the system prompt, tools, or history should be tested before it leaves Claude Fable 5.1 or Claude Mythos 5.1.